# Corporations and AI agents compared: Yusuke Kaji's analogy

When Anthropic asked Yusuke Kaji, General Manager of AI for Business at Rakuten, what end state his company is building toward with Claude Managed Agents, he answered with two comparisons. Claude Managed Agents is Anthropic's suite of composable APIs for building and deploying cloud-hosted agents at scale, and Rakuten uses it for agents across engineering, product, sales, marketing, and finance.

## What agents are, and what they are not

Kaji set aside two ways of describing AI agents and offered a third.

| Description of AI agents | Rakuten's view, according to Kaji |
|---|---|
| Future colleagues | Not how Rakuten sees them |
| Competitors | Not how Rakuten sees them |
| "Systems around us" | How Rakuten sees them |

## Which cost each one reduces

His second comparison places agents beside the corporation as an institution.

| Institution | Cost it reduces | Standing of the claim |
|---|---|---|
| The modern corporation | The cost of coordination | Kaji's argument about why it was invented |
| AI agents | The cost of innovation | Rakuten's belief about what agents will do |

Kaji's own sentences were: "The modern corporation was invented to reduce the cost of coordination. We believe AI agents will do the same for innovation." The first looks back at the reason the corporation exists, and the second is a forward-looking belief held by Rakuten.

## Where the analogy leads

From the second comparison Kaji drew the company's aim. "Our end state is simple," he said: "Rakuten becomes an entity that lowers the cost of innovation so we can accelerate our contribution to society." Cheaper innovation is the means in that statement, and a faster contribution to society is the stated purpose.